An onboarding bot for a project-management app works in two stages. Claude generates an FAQ from a prompt the developer is tuning, and the bot answers eval questions from that FAQ. To check for noise, the developer rescored last week's FAQ, saw almost no movement, and planned to keep any edit that gained one point.

That check missed a source of variation. In eval hill-climbing (`/claude-api hillclimb`), a no-change control is a run without the candidate edit, scored alongside it. Where a stochastic build, here the FAQ generation, sits between the lever being changed and the score, the control must re-run the build and not just the scorer. The re-run also estimates the same-environment flip rate for free: how often cases change outcome with nothing altered. That rate is a noise floor, and the keep gate should not be set inside it.